Seeing how far a slide-deck agent's score has moved between runs requires a recorded starting point. Anthropic's Eval-Driven Agent Development workshop creates one on the first grading run with `npm run eval -- --all --baseline`, which saves that score so that later runs report deltas, or differences, relative to it. Whenever a participant wants to look at those saved results again, the command to use is `npm run show-baseline`.